Names of files, project documents and artifacts do not appear in the Activity Feed of the Claude Compliance API. A parser reading these activities will meet one of three cases: the field is absent, it is an empty string, or it is `null`. That holds as of September 24, 2026, for new records and for those logged earlier. The affected fields are `title` and `filename`.